A brand manager is pleased that @Claude can retain instructions in her team's Slack channel, and she writes four paragraphs on voice, with history, rationale and examples, planning to save the lot.

She should trim it first. Claude Tag stores such instructions in channel memory, and entries there should stay short, because a long one crowds out everything else. An entry of suitable size packs several rules into one sentence:

```text
@Claude remember for this channel: headlines use sentence case, "sign up" is the verb and "signup" is the noun, and the product is never called a platform.
```

The longer material still has a place. A full style guide can be linked in the channel or stored in a connected tool that Claude can read, which avoids restating its contents in memory.